An app that registers a global OpenTelemetry tracer provider will find new spans from the Anthropic TypeScript SDK among its exported traces once it upgrades, and its requests will carry trace context headers supplied by the global propagator. The cause is the client's native OpenTelemetry tracing support, which version 0.134.0 introduced on 2026-10-14. Either of two switches disables it. One is a variable in the environment:

```sh
ANTHROPIC_OPEN_TELEMETRY=false
```

The other is `openTelemetry: false`, passed to the client.